Workspaces decide where Claude Managed Agents objects appear. An API key belongs to one workspace, and every object created with that key lands there. The Console displays only whichever workspace is currently selected. For this reason the launch-your-agent skill has the founder note which workspace a key belongs to at the moment of creating it, and its API reference gives this behavior as the answer to the complaint "I can't see it in the Console."